**Budgeting for a Claude agentic search benchmark run**

Plan on a few hundred dollars and a couple of hours, at moderate concurrency, to run all 900 questions of a benchmark against Claude through the Messages API. A quick trial is much smaller, since 3 demo questions finish in about 5–10 minutes and cost a few dollars. Both estimates describe the Python agentic search harness that the Claude Cookbook published on June 25, 2026, where only the three-question demo runs live and the 900-question run is left to the reader.